**Picking a number out of the air for a rail-timetable checker**

How much room should Claude get to reason about clashing train schedules? The developer of a timetable checker for a heritage railway copied a figure from a forum post and plans to use it with whichever Claude model he deploys.

That allowance is the budget in extended thinking on Claude Platform, and it can't be chosen freely, because budget rules govern it. Support for extended thinking is also specified model by model, so a setup written for one Claude model shouldn't be assumed to carry over to another. He has two checks to make, in order. First he confirms that his chosen model supports extended thinking. Then he tests his figure against the budget rules. The Extended thinking reference covers both model support and budget rules.